**`coworkEgressAllowedHosts`: no more automatic entries (Claude Desktop v2.37337.1, 3P)**

`coworkEgressAllowedHosts`, the list of hosts the agent's tools can reach in third-party (3P) deployments, stopped receiving automatic additions in Claude Desktop v2.37337.1 (2026-10-13). The hosts of the inference provider, the gateway, and the OTLP collector, along with `api.anthropic.com`, were no longer added for admins. They must be listed explicitly if agents' shell commands, web fetches, or http hooks call them.